**Worked example: three sessions on a 16 GB Mac in Claude Code Desktop**

Priya runs parallel sessions with the iOS Simulator pane, a public beta on macOS for Pro, Max, Ultra, Team, and Enterprise plans (excluding third-party providers and Enterprise organizations with a HIPAA configuration enabled). Her Claude Desktop is newer than v19.9903.0, Claude Code Desktop booted her simulators, and neither Device Hub nor Apple's Simulator app is open.

*Step 1.* Two simulators are running, and her first two prompts name neither. In each session Claude picks a running simulator that no other session is using, a behavior that needs v18.35363.0 or later. When Claude finishes responding in one session, a different session can install its build on that simulator.

*Step 2.* A third session starts while both are busy. The limit is about one running simulator per 8 GB, so roughly two on her Mac. One simulator has some iOS services off and counts as half, for a total of 1.5. That is below the limit, so Claude boots another.

*Step 3.* Claude hasn't used the new device before, so the app asks Priya to allow controlling it and taking screenshots. In Bypass permissions mode it might not ask.

*Step 4.* A booted simulator normally shuts down after about 60 unused minutes once Claude is idle in every local session, and a pane showing it counts as use. Her attached devices have now reached one per 8 GB, so any but the most recently used can shut down after about 10 unused minutes. With Device Hub or the Simulator app running, they would be left on.

*Step 5.* To stop one now, she clicks the device's name at the top of the pane and selects **Shut down iPhone 17**. A simulator booted outside Claude Code Desktop wouldn't shut down automatically.